A review of 4-6 weeks is part of preparing a Zoom Meeting SDK bot to join external meetings, as stated in the bot-authentication reference of the partner-built Zoom plugin in anthropics/knowledge-work-plugins. The reason is that credentials issued for development are limited to the developer's own Zoom account and do not cover external meetings. What the review leads to, and what such a bot requires, is a set of production credentials.